A wedding photographer's bookkeeping script has two things to hand to Claude: a Python class describing a bill, and the raw text of a bill from the print lab. Its author is unsure which goes where, and whether to build an empty object from the class first.

Structured outputs, the Claude Platform feature that makes a response follow a JSON schema, keep the two separate. In the Anthropic Python SDK's `client.messages.parse()`, `output_format` receives the Pydantic class itself, written `output_format=Invoice` with no parentheses. The unstructured text belongs in a normal user message.

```python
import anthropic
from pydantic import BaseModel

class Invoice(BaseModel):
    invoice_number: str
    total_amount: float

client = anthropic.Anthropic()
invoice_text = "Invoice #4410 - 3 albums - Total: $720.00"

response = client.messages.parse(
    model="claude-opus-5-6",
    max_tokens=4096,
    output_format=Invoice,
    messages=[
        {"role": "user", "content": f"Extract invoice data from: {invoice_text}"}
    ],
)
print(response.parsed_output)
```